**Can the Traces endpoint URL on a Claude OpenTelemetry destination point to a different server than the main OTLP URL? I assumed it's a free-form override.**

No. Its host must match the host of the **OTLP endpoint URL**.

By default, the Claude API sends traces to the **OTLP endpoint URL** plus `/v1/traces`. The optional **Traces endpoint URL** exists for observability platforms that receive traces somewhere else, and it takes a full URL. In the Claude Console, it's under **Advanced** in the **Traces** section. This pair is valid because both URLs share `gateway.example.com`:

```
OTLP endpoint URL:    https://gateway.example.com/otlp
Traces endpoint URL:  https://gateway.example.com/custom/traces
```

With the second field set, the API uses that URL for traces.